How does a program tell whether Claude's last reply had a workspace at all? A Go developer building slide decks for a dance competition's judges tried comparing the id with `nil`, expecting a pointer.

On the Messages API the workspace is called a container, and the Anthropic Go SDK exposes the id of the one that a response used as `response.Container.ID`. It is a string, and it equals `""` when the response has no container. The check is therefore a comparison with the empty string. When the id is non-empty, wrap it with `anthropic.String(...)` and assign it to the next request, whose `OfContainers` value already holds the same Agent Skills.

```go
if response.Container.ID != "" {
    next.Container.OfContainers.ID = anthropic.String(response.Container.ID)
}
```

An empty id is never assigned, so `next` then goes out with `Skills` alone.